**Prefill: rejected on some Claude models, served without thinking on others**

Prefill is a Claude API request whose last message has the `assistant` role. Its outcome depends on the model:

- Claude 4.6 and later models, plus Claude Mythos Preview, reject the request.
- Other models, such as Claude Opus 4.5 and Claude Haiku 4.5, accept it, but the API serves that request with thinking off.

In neither group does a prefilled request come back with thinking.